A permission policy, set through `permission_policy` on a tool (`permissionPolicy` in Java and PHP, `PermissionPolicy` in C# and Go), tells the Claude Managed Agents (beta) server what to do with a call: allow it, hold it for your approval, or evaluate it. Most tools should use `auto`. Switch a tool to `always_ask` in two cases: you cannot undo the changes it makes outside the sandbox, or end-user text you relay or text in a tool result should not be enough to make it run.